**`name` and the other body parameters of Create Workspace**

`name` is the single required body parameter of Create Workspace (`POST /v1/organizations/workspaces`), a beta organization endpoint of the Claude API. It holds the Workspace's name as a string with a minimum length of 1 and a maximum length of 255 characters. Six further parameters are optional: `data_residency`, `display_color`, `external_key_id`, `inference_data_privacy`, `tags` and `user_profile_id`.

```json
{
  "name": "Staging"
}
```